Product descriptions that must read as ordinary paragraphs are better requested by describing the result. A prompt that only forbids markdown names the unwanted format and leaves the wanted one unstated. Telling Claude that its response should be composed of smoothly flowing prose paragraphs gives it a target. This approach, saying what to do instead of what not to do, is recommended for current Claude models such as Claude Opus 5.6.